A Model Context Protocol (MCP) Specification Enhancement Proposal (SEP) that is pulled back during `draft` ends as `withdrawn`. One that is accepted continues until its specification text, reference implementation and, where required, conformance test are done. The sponsor checks those items before the pull request merges and marks completion with the `final` status. Should a newer SEP later replace the finished one, the older proposal is marked `superseded`.